**Q: I'm new to the Claude API. Is there a setting that makes Claude Sonnet 5 faster and cheaper, and what do I get if I never touch it?**

The setting you want is the effort parameter. It tunes Claude's intelligence against token spend, letting you give up some capability in exchange for faster speed and lower cost.

When you leave it unset on Claude Sonnet 5, effort defaults to `high`. That is the same default as on Claude Sonnet 4.6, and it balances token usage and intelligence for most use cases. To spend fewer tokens, experiment with `medium` or `low`. For the hardest coding and agentic tasks, move in the other direction and raise effort to `xhigh`.